**Issue Severity Classification in ib-check-deck**

The Issue Severity Classification of the ib-check-deck skill ranks the problems found in a presentation on three levels. The skill is part of the Pitch Agent plugin in Anthropic's anthropics/financial-services repository on GitHub. Critical issues are marked "must fix before client delivery". Important issues are marked "should fix". Minor issues are marked "polish items". The same three names head the issue sections of the skill's Deck Check Report template.